Get Bundle Domain, a beta Claude Tag endpoint in the Claude API, can be called with curl to fetch one Bundle Domain, a network rule of a Bundle. Set `BUNDLE_ID` to the Bundle's `capp_` identifier, `DOMAIN_ID` to the Bundle Domain's `apr_` identifier and `ANTHROPIC_API_KEY` to the API key, then run:

```bash
curl https://api.anthropic.com/v1/organizations/claude_tag/bundles/$BUNDLE_ID/domains/$DOMAIN_ID \
    -H 'anthropic-version: 2026-10-21' \
    -H 'anthropic-beta: experimental-claude-tag-2026-10-21' \
    -H "Authorization: Bearer $ANTHROPIC_API_KEY"
```